**Matching a teaching task to a MagicSchool tool**

MagicSchool is a Claude-powered platform for K-12 educators and students. This guide pairs common tasks with the tools that Anthropic's MagicSchool case study describes.

**If the task is planning or routine paperwork,** a simple prompt is the starting point. The platform can generate over a dozen artifacts from teacher prompts, including curriculum plans, quizzes, behavior support plans and report card comments.

**If the task is preparing math problems,** the spiral review tool applies. It uses Claude to generate problems that are pedagogically sound and intellectually stimulating. Founder Adeel Khan said, "Claude is almost always accurate for K-12 math, and creates the types of problems teachers actually want to use with students." That assessment is Khan's, and the case study does not name the Claude model version involved.

**If the task is drafting an Individual Education Plan (IEP),** the IEP generator turns teacher observations into a comprehensive draft plan while protecting student privacy. Khan explains that when a teacher includes the student's name by accident, the AI removes it in the background.

**If the task is improving student essays before grading,** the writing feedback tool fits. Teachers can customize assessment criteria for each assignment. Students then upload drafts, get instant and constructive feedback aligned with what the teacher expects, and can engage with the AI about it. Khan describes this as a low-stakes opportunity for the student to improve an essay before turning it in, with higher quality essays reaching the teacher.